# How to give each Claude Code notification its own alert

A hook is a handler that Claude Code runs automatically at a point in its lifecycle. The `Notification` event fires when Claude Code sends a notification, and its matcher selects by notification type.

**1. Add one entry per type.** Each object in the `hooks.Notification` array has its own matcher and its own handlers. This configuration runs one script when Claude needs permission approval and another when Claude has been idle:

```json
{
  "hooks": {
    "Notification": [
      {
        "matcher": "permission_prompt",
        "hooks": [
          { "type": "command", "command": "/path/to/permission-alert.sh" }
        ]
      },
      {
        "matcher": "idle_prompt",
        "hooks": [
          { "type": "command", "command": "/path/to/idle-notification.sh" }
        ]
      }
    ]
  }
}
```

**2. Read the input.** A command hook gets JSON on stdin. On top of the common input fields, a Notification hook receives three more: `message` is the notification text, `notification_type` names the type that fired, and `title` is optional. A permission alert looks like this:

```json
{
  "session_id": "abc123",
  "transcript_path": "/Users/.../.claude/projects/.../00893aaf-19fa-41d2-8238-13269b9b3ca0.jsonl",
  "cwd": "/Users/...",
  "hook_event_name": "Notification",
  "message": "Claude needs your permission",
  "notification_type": "permission_prompt"
}
```

There is no `title` in this payload, so write scripts that work when it is absent.

**3. Don't try to change the notification.** These hooks can neither block a notification nor modify it. If your script returns `systemMessage` or `continue`, Claude Code discards those fields. It does still emit the `terminalSequence` output field.